Next to the source code of Omar's small booking app sit files that hold its environment settings and keys. He would like Claude Code to work on the app while those files, and git's internal folder, stay unedited.

The claude-automation-recommender skill, from the claude-code-setup plugin, recommends a PreToolUse hook that blocks Edit/Write to sensitive paths. Hooks are commands that run automatically in response to Claude Code events. The skill looks for three groups of paths:

- environment files: `.env`, `.env.local`, `.env.production`
- secret files: `credentials.json`, `secrets.yaml`
- git internals: the `.git/` directory

The stated purpose is to prevent accidental secret exposure or git corruption. Omar's project contains `.env.local` and `credentials.json`, so it matches the pattern. The skill analyzes without modifying files, so asking it does not install the block; the hook configuration goes in `.claude/settings.json`.